**Finding a Zoom Video SDK Windows sample for recording or streaming**

A developer who wants to see Zoom cloud recording working in a Windows app built on the Zoom Video SDK should open VSDK_CloudRecording. For RTMS, which the Zoom plugin's samples reference labels "Real-time messaging service", the matching sample is VSDK_RTMSDemo. Both appear in the "Recording & Streaming" category of the plugin's Video SDK Windows samples reference, a file found in the `anthropics/knowledge-work-plugins` GitHub repository under `partner-built/zoom-plugin`.